**Q: Procurement is choosing between AWS, Google Cloud and Microsoft for hosting our Claude agent. It relies on parallel tool calls. Does that rule any of them out, or leave us on a beta?**

None of the three is ruled out, and none puts you on a beta. Parallel tool use, where Claude returns several tool calls in one response, has stable status on each of these platforms:

- Claude API
- Amazon Bedrock
- Amazon Bedrock (bedrock-runtime)
- Claude Platform on AWS
- Claude Models on Google Cloud (Anthropic managed)
- Claude Models on Google Cloud (Google managed)
- Microsoft Foundry

So on AWS you have both Bedrock, including bedrock-runtime, and Claude Platform on AWS. On Google Cloud, the Anthropic managed and Google managed offerings both qualify. Microsoft is covered through Foundry.